**Our agents like to fan out over hundreds of documents with dynamic workflows, and we host Claude Managed Agents ourselves. The server regularly has well over a hundred of those agents going. How big a machine should it be?**

Give each server 4 vCPUs and 8 GiB of memory. That size is the recommendation for a self-hosted Claude Managed Agents server whose workflow runs often approach 128 workflow agents at once, which is the per-server maximum when `scheduler.max_concurrent_turns` has its default value. Regularly running over a hundred puts you in that range.

The figures apply to each server. Add 1 GiB of memory if you use the Files API. Dynamic workflows, in which an agent-written script starts many agents as a background run, are in beta.